An analyst at a rural housing nonprofit needs research on one county and expects it to take several rounds. She wants to stay in Claude while it runs, steer it when her needs change, and have a say before anything large goes ahead.

The MAIA connector for Claude supports that way of working. MAIA is a geospatial research engine for U.S. places, and it builds answers as projects with a map and a table. Through the connector she can start a project for a county and send follow-up requests as new questions come up. During a run, she can answer MAIA's questions and approve larger steps. She can also check progress, and she can review her projects' layers and views. The connector's tools include `find_county`, `create_project`, `send_message`, `respond`, `approve_step` and `get_run`.